A knowledge-management lawyer is preparing an agent for a live deal. She asks where it learns her team's document categories, what heading its reports carry, and how they reach the team's chat channel.

The `diligence-grid` agent in anthropics/claude-for-legal takes all three from the deploying team's configuration. Watch mode, which classifies new data-room uploads, uses the request-list categories in the corporate-legal `CLAUDE.md`; she re-runs `/corporate-legal:cold-start-interview` before wiring watch mode into a live deal.

The `grid-writer` worker prepends the work-product header from the `## Outputs` configuration. That header differs for lawyer and non-lawyer reviewers, so it should be confirmed with the legal team before deploying.

The agent never posts to Slack directly. Reports are files, and a `handoff_request` tells the team's orchestrator which channel to route them to. She sets the deal channel in the House style part of `CLAUDE.md`.